**Q: How do I get PR Steward off just one PR?**

You have two ways to do it, and both apply to that single GitHub pull request. PR Steward, the Claude agent that pushes fixes to pull requests you open, marks a pull request that it's watching with the `claude-pr-steward-watching` label. Remove that label and it stops. Alternatively, post this comment on the pull request:

```text
@claude stop
```

Use either one when you want to take over a particular pull request yourself. Turning PR Steward off or limiting it across every pull request that you open is a different control, which lives in your settings on claude.ai.